Dispatchers at a small ferry company query a schedule assistant a few times an hour, often twenty minutes apart. The assistant's system prompt holds the whole season's timetable, and the Java developer wants the reusable copy of it to last across those quiet gaps.

Prompt caching on the Claude API has a lifetime setting, called the TTL (time to live). In the Claude Java SDK it is the optional `.ttl(...)` call on `CacheControlEphemeral.builder()`, the builder for the marker that flags a block for caching. It takes `CacheControlEphemeral.Ttl.TTL_1H` for one hour or `CacheControlEphemeral.Ttl.TTL_5M` for five minutes. Twenty-minute gaps point to the one-hour value.

```java
.systemOfTextBlockParams(List.of(
    TextBlockParam.builder()
        .text(timetable)
        .cacheControl(CacheControlEphemeral.builder()
            .ttl(CacheControlEphemeral.Ttl.TTL_1H)  // optional; also TTL_5M
            .build())
        .build()))
```

The block goes through `.systemOfTextBlockParams(...)` because `.system(String)` can't carry cache control.